An operations engineer inherits an AWS account where every resource was set up by hand in the console. Nobody can say how to rebuild it, and her manager asks her to get the whole setup written down in files that the team can review and reuse.

What she is after is infrastructure-as-code, meaning cloud resources defined in code files. The AWS Core plugin, listed in the Claude plugin marketplace, includes skills to author infrastructure-as-code, and its listing names two tools for this: CDK and CloudFormation. Her practical check is therefore short. If her team plans to write its definitions in either CDK or CloudFormation, that choice is one the plugin's authoring skills cover. She can review the listing at claude.com/marketplace/plugins/aws-core, where authoring infrastructure-as-code appears first among the skills for building, deploying, and operating applications on AWS.